A `file_id` in the Claude Files API should be treated as a server-side reference. An application should never accept one from an end user or any other untrusted source. Files are accessible to the whole workspace, so a user-supplied ID would let one user read content that another user uploaded. The mapping between users and their files belongs in the application.